**Quick check: is Claude's thinking between tool calls a beta feature, and what's its data-handling status?**

The feature is interleaved thinking, and its status depends on the model. It is offered on select models, either as available or in beta. On the Claude API, for example, Claude Opus 5.6 and Claude Sonnet 5.6 have it as available, while Claude Opus 4.5 and Claude Haiku 4.5 have it in beta, only with the deprecated extended thinking.

For data handling, interleaved thinking is eligible for zero data retention, with restrictions that apply to Covered Models. It is also eligible for HIPAA readiness. The applicable endpoint is `/v1/messages`.